**Q: Our artifact allowlist needs exact names. For any given release of the Claude Enterprise MCP tunnel, how many artifacts are there, and what identifies each one?**

**A:** There are three. The tunnel stack, the set of components that you deploy for an MCP tunnel, is published as one Helm chart and two container images:

- The Helm chart is named `tunnel`.
- The proxy image is named `tunnel-gateway`.
- The tunnel client image is named `tunnel-client`.

Every release lists two identifiers for each of them: a version and a `sha256` digest. Release 3.0.0 of December 15, 2026, for example, listed chart `3.0.0`, proxy `v1.0.0` and tunnel client `v0.4.9`, each with its own digest. An allowlist row can therefore hold the name, the version and the digest.